After approving his company's plugin catalog in Claude Code managed settings (the admin-owned policy), Tomás expected the team's release plugin to show up on every laptop. A day later, nobody had it. His file contained this:

```json
{
  "strictKnownMarketplaces": [
    { "source": "github", "repo": "example-corp/approved-plugins" }
  ],
  "allowManagedHooksOnly": true
}
```

`strictKnownMarketplaces` is a marketplace allowlist. It controls which plugins can be installed, but it doesn't register anything. To put a plugin on every machine, the managed file needs two more keys. `extraKnownMarketplaces` registers the marketplace on each machine, and `enabledPlugins` names the plugins to install and enable from it.

Both keys also matter for the plugin's hooks, the scripts that can allow, ask about or block an action before Claude acts. Under `allowManagedHooksOnly`, plugin hooks run only when managed settings force-enable the plugin, so Tomás needs both keys to keep his plugin's hooks running.